A login user, a purchaser and a billing account can all be called a "customer", so the sample ShopCo skill in Anthropic's `data` plugin assigns each meaning its own table and ID column: `user_id` in `CORE.DIM_USERS`, `customer_id` in `CORE.DIM_CUSTOMERS` and `account_id` in `CORE.DIM_ACCOUNTS`. For purchasers `customer_id = user_id`, a 1:1 link, while one account can have many users in B2B, with `account_id` as the join key. This mapping for the fictional company appears under the heading Entity Disambiguation in the example skill generated by `data-context-extractor`.